After a conference, an events assistant has ten Asana tasks to mark finished. She would like to send them in one call, and she hopes that bundling will also use up less of her request allowance.

The first wish is met by Asana's Batch API, and the second is not. The asana-api skill's reference in Anthropic's claude-tag-plugins repository says that `POST /batch` takes up to 10 sub-requests in `data.actions[]`, each shaped `{relative_path, method, data?, options?}`, with `relative_path` rooted at `/api/1.0`. The reply is an array of `{status_code, body, headers}` in request order, so she can match each result to its action.

Each action still counts as a separate request against the standard per-minute rate limiter and the concurrent request limiter. Her 10-action batch consumes 10 requests. If any action would exceed limits, the whole batch returns `429`.